Capital call status, limited partner (LP) holdings, valuations and documents are four things that AngelList says should be instant to look up but take too much of a fund manager's time. Its Claude marketplace listing claims two results from moving those lookups to a prompt: questions from LPs are answered on the spot, and one prompt replaces workflows that previously needed an email chain. The product credited with both is AngelList MCP, the basis of the AngelList plugin for Claude.